**Why bother marking the system prompt explicitly when automatic caching on the Claude API already covers everything before its breakpoint?**

The explicit marker buys you a fixed read point. Prompt caching is a prefix match, so a change at some position invalidates every breakpoint at or after it. Automatic caching, the top-level `cache_control` field, places its single breakpoint at the tail of the conversation, downstream of anything that shifts in `messages`.

A `cache_control` marker on the last block of the static system prefix sits upstream of all that. The render order is `tools`, then `system`, then `messages`, so the marker caches tools and system together, and the expensive shared part of an agent's prompt stays readable whatever happens later in the conversation.